**How do I stop a tool runner partway through? I'm using the Anthropic TypeScript SDK and want a timeout on the whole thing.**

Use an `AbortSignal`. The `BetaToolRunner` that `anthropic.beta.messages.toolRunner()` returns accepts one. Create an `AbortController`, pass its signal in the second argument (the request options, separate from the params object), and call `controller.abort()` when you want to cancel.

```ts
const controller = new AbortController();

const runner = anthropic.beta.messages.toolRunner(
  {
    model: 'claude-sonnet-5-6',
    max_tokens: 1000,
    messages: [{ role: 'user', content: 'Do a long task' }],
    tools: [longTaskTool], // a runnable tool you defined, e.g. with betaZodTool
  },
  { signal: controller.signal },
);

// Cancel after 5 seconds
setTimeout(() => controller.abort(), 5000);

const finalMessage = await runner;
```

That one signal goes to two places: the API calls that the runner makes, and the `run` method of each tool, which receives it through the `BetaToolRunContext`.